**How to clear two permission errors when setting up Claude Code on macOS or Linux**

*The native install can't write its directories.* Start by testing them in Bash or Zsh. This loop makes any missing directory and prints whether it is writable:

```bash
for dir in ~/.claude/downloads ~/.local/bin ~/.local/share/claude ~/.local/state/claude ~/.cache/claude; do
  mkdir -p "$dir" && test -w "$dir" && echo "writable: $dir" || echo "not writable: $dir"
done
```

A `not writable` line, or an install error naming a path inside one of these directories, calls for taking ownership of the whole set, not only the one that failed:

```bash
sudo mkdir -p ~/.claude/downloads ~/.local/bin ~/.local/share/claude ~/.local/state/claude ~/.cache/claude
sudo chown -h $(whoami) ~/.claude ~/.local ~/.local/bin ~/.local/share ~/.local/state ~/.cache
sudo chown -R $(whoami) ~/.claude/downloads ~/.local/share/claude ~/.local/state/claude ~/.cache/claude
```

The `-h` line handles `~/.local/bin` and the parent directories, and the `-R` line handles the install directories along with their contents. Run the Claude Code install command again afterward.

*An npm global copy won't uninstall.* When `npm uninstall -g @anthropic-ai/claude-code` fails with a permission error, leave that copy in place and make your shell find the native `claude` ahead of it:

1. Run `claude install` if `~/.local/bin/claude` doesn't exist yet.
2. Use `export PATH` commands for Zsh or Bash to move `~/.local/bin` to the front of your PATH. Do this even when the directory already appears in PATH, because its position is what matters.
3. Open a new terminal and run `which -a claude`. The first entry should be `/Users/you/.local/bin/claude` or `/home/you/.local/bin/claude`.